**Q: My plan was to have leadership pick the Claude Cowork use cases up front and assign them to each department. That's the recommended way to start, right?**

No, Anthropic recommends the opposite for Month 1. Its guide "Deploying Claude across your organization" says to find your Claude Cowork power users, meaning the early adopters already experimenting with the tool in their day-to-day work. Most of them are already using AI for chat, and they become your first pilot leads. The guide advises letting these people surface the use cases that matter to their function rather than prescribing them from above. Top-down action comes later, in Months 4-6, when what worked for those teams is provisioned across the organization.